**Q: With `betaZodTool` I put extra definition fields right in the config object. Where do they go for the MCP and memory tool helpers?**

They go in the last argument. In the Anthropic TypeScript SDK, `mcpTool`, `mcpTools` and `betaMemoryTool` each take the other fields of their tool definition as the final argument of the call.

This differs from the three schema-based beta helpers. `betaZodTool`, `betaStandardSchemaTool` and `betaTool` accept the additional tool definition fields, such as `strict: true` or `cache_control: { type: 'ephemeral' }`, in the same object as `name`, `inputSchema`, `description` and `run`. When you use `mcpTool`, `mcpTools` or `betaMemoryTool`, supply the extra fields last in the argument list.